**Sealed Safety Data storage**

**Sealed Safety Data storage** is one of two storage settings on a Claude Platform workspace that uses Enterprise Frontier Safeguards (EFS, beta). It sets where Anthropic sends Sealed Safety Data, which consists of prompts, responses and model reasoning, encrypted in Anthropic's format. Your team can't read this data, even when it sits in your own bucket. The Claude Console can't create an EFS workspace unless a bucket is selected under this setting.